A cardiologist about to lead a device study asks what she would be promising about changing course midway, especially if a patient were suddenly in danger. Her draft uses the second template for the Statement of Compliance in the clinical-trial-protocol skill for Claude Code, from Anthropic's anthropics/healthcare repository.

Under that template, the Principal Investigator assures that no deviation from, or change to, the protocol will take place without two kinds of clearance. One is prior agreement from the Investigational New Drug (IND) or Investigational Device Exemption (IDE) sponsor and from the funding agency. The other is documented approval from the Institutional Review Board (IRB). There is a single exception: "except where necessary to eliminate an immediate hazard(s) to the trial participants." A change made for convenience would need the agreement and approval first, while a step needed to remove an immediate hazard falls under the exception.